A Claude Security scan that has been stopped cannot be picked up again, and usually it leaves no report behind. There are two ways to end up there while the scan is in progress. One is to hit `Ctrl+C` twice. The other is to press `q` and answer the confirmation with `y`; answering `n` keeps the scan going. This is how quitting works in the full-screen view opened by `claude-security --tui`.